An MCP connector test that Anthropic ran on August 19, 2026 attached a public GitHub MCP server to a 20-issue triage agent on Claude Sonnet 5. The requests contained no tool search tool. Three runs with the server's toolset deferred cost $0.56 per run, 20% below the $0.70 of three runs with it loaded. Each arm got 17, 16, and 16 issues right. Tool use differed: loaded runs called `issue_read` 3 or 4 times apiece, and deferred runs called none of the server's tools.